**Can I see which roles a compliance group has, and is it safe to just loop over them?**

The Claude API's Get Compliance Group endpoint, `GET /v1/compliance/groups/{group_id}`, reports them in the `roles` field, which lists the IDs of the roles assigned to the group. The entries are role ID strings, for example:

```json
"roles": [
  "rbac_role_01SGBg3kEnZrdsVR2QmyJbvD",
  "rbac_role_01HtCd4mFoAseWS3RnzKcwE7"
]
```

Looping without a check isn't safe. The field's type is an array of strings or null, so a response may carry `null` where you expect a list. Test for null before you iterate, and declare the field as nullable in any typed model of the response.